`BetaInputTokensTrigger`, `BetaToolUsesKeep` and `BetaInputTokensClearAtLeast` are the value types for the settings of `BetaClearToolUses20250919Edit`, the edit that clears tool uses in context editing (beta) in the Claude API C# SDK. They pair up in order with the properties `Trigger`, `Keep` and `ClearAtLeast`. Each is constructed with a number, and the figures below are examples. None of the three settings is required.

```csharp
new BetaClearToolUses20250919Edit
{
    Trigger = new BetaInputTokensTrigger(30000),
    Keep = new BetaToolUsesKeep(3),
    ClearAtLeast = new BetaInputTokensClearAtLeast(5000)
}
```